**Q: My system prompt says "work it out in your thinking first." Do I have to turn thinking on myself in the Claude Messages API?**

That depends on the model. With `claude-opus-5-6` you don't, because thinking is on by default, so a request with just `model`, `max_tokens`, `system` and `messages` is enough. For a Claude 4.6 or later model that has thinking off by default, add this field to the request to use it:

```json
{
  "thinking": {"type": "adaptive"}
}
```

Check the default for the specific model you call before deciding whether the field is needed. When thinking is in use, its tokens count toward `max_tokens` and are billed as output, so a limit such as `1024` suits even a one-letter answer better than `1`.